Client-side refusal fallbacks that never take effect, with no warning, can be a placement problem in Go. On an Anthropic Go SDK client built with a `bedrock.With...` or `vertex.With...` option, two placements silently disable the middleware: after that option, and on an individual call. The working position for `option.WithMiddleware(betafallback.BetaRefusalFallbackMiddleware(...))` is in the `anthropic.NewClient` arguments, ahead of the platform option.

```go
// wrong order: the middleware does nothing (... stands for its arguments)
client := anthropic.NewClient(
    // bedrock.With... or vertex.With... option here
    option.WithMiddleware(betafallback.BetaRefusalFallbackMiddleware(...)),
)
```